**Since user management in the Claude Enterprise Admin API is a beta, I assume every call has to carry a beta header. Is that so, and what is the value?**

Only some calls need it. Under Anthropic's Claude changelog entry of July 14, 2026, requests for groups and requests for custom roles must include this header:

```
anthropic-beta: ce-user-management-2026-07-13
```

Requests for members and invites need no beta header at all. Listing members, finding one by email address, changing a role, removing someone, and sending or withdrawing an invite therefore go without it. The date inside the header value is 2026-07-13, one day before the date of the announcement.